Reviewers at a mobile-app agency complain that their refactoring agent, built on Claude Sonnet 5, edits files without saying why and signs off with a one-line confirmation. A developer had earlier turned down a setting to save money.

That setting, effort (`output_config.effort`), explains the behavior. With tool use, effort affects both the tool calls themselves and the explanations around them, on Claude Sonnet 5 as on other models that support the parameter.

At lower levels, the model tends to combine multiple operations into fewer tool calls, make fewer calls overall, proceed directly to action without preamble, and confirm tersely after finishing. At higher levels, it might make more tool calls, explain its plan before acting, give detailed summaries of changes, and include more comprehensive code comments.

Since the reviewers want plans and summaries, the agency can raise the level, for example back to `high`, the Claude Sonnet 5 default.